**Finding a plugin's subagent after typing `@` in Claude Code**

If you type `@` in Claude Code to look for a subagent supplied by an enabled plugin, expect the entry to start with the plugin's name. A `code-reviewer` agent from `my-plugin` shows up as `my-plugin:code-reviewer`. An entry with an extra segment, like `my-plugin:review:security`, comes from a plugin that sorts its agents into subfolders. These colon-separated identifiers are the subagents' scoped names.